`oauth_scope` on a Claude API Workload Identity Federation rule accepts two values through the API: `workspace:developer` and `workspace:inference`. A rule with any other scope, `org:admin` for example, is managed in the Claude Console. In the Anthropic Terraform provider, an `anthropic_federation_rule` resource sets the scope like this:

```hcl
oauth_scope = "workspace:developer"
```